**Upgrading a Compose stack with extra files or a custom project name**

Some Docker Compose deployments of self-hosted Claude Managed Agents use additional Compose files or their own project name, and the terminal used for the upgrade has to be told about both. A custom project name is exported as `COMPOSE_PROJECT_NAME`. Extra files require a complete list, one that also names the base `docker-compose.yml` and `docker-compose.override.yml` if you have it. That list goes in `COMPOSE_FILE`, as in this example:

```bash
export COMPOSE_FILE=docker-compose.yml:docker-compose.egress.yml
```